**Briefing: Controls over Memory in Claude Managed Agents**

*For platform administrators*

Claude Managed Agents includes built-in memory, which lets agents retain what they learn across sessions. Anthropic built it for enterprise deployments, and it comes with scoped permissions, audit logs, and full programmatic control. The controls fall into four areas.

**Access.** Memories live in stores, and one store can be shared across multiple agents with different access scopes. Anthropic's example pairs an org-wide store that might be read-only with per-user stores that allow both reads and writes.

**Concurrency.** Several agents can work against the same store at the same time, and they do so without overwriting each other.

**History.** A detailed audit log tracks all changes to memory. From it, a developer can tell which agent and which session a given memory came from. Two corrective actions apply to that history: rolling back to an earlier version, and redacting content from it.

**Visibility.** Updates to memory also surface in the Claude Console, where they appear as session events. These events let developers trace what an agent learned and where that knowledge came from.

Provenance can thus be checked in two places. The audit log records the agent and session behind each memory, and the Claude Console displays updates as events of the session.